A genetics lab manager, Ingrid, finds that Claude can't look things up on the research sites her plugins point to, and it can't install a package that her analysis needs.

Ingrid uses Claude Science, a set of research plugins and interactive viewers in Claude chats, and two of its setup settings govern these cases. **Allow plugin-listed web requests** lets Claude look things up on the websites that the plugins list. Without it, the plugins are limited. **Use the internet while making files** lets Claude install packages.

The second setting has another job: Claude also needs it to reach the plugin-listed websites. For lookups on those sites, Ingrid therefore checks that both settings are on. Installing packages depends on **Use the internet while making files**.